The `type` value inside `cache_control` has one supported setting in Claude prompt caching: `ephemeral`. An entry lives for 5 minutes unless the 1-hour duration is set. This Python request enables automatic caching with the default lifetime:

```python
client = anthropic.Anthropic()

response = client.messages.create(
    model="claude-opus-5-6",
    max_tokens=1024,
    cache_control={"type": "ephemeral"},
    messages=[{"role": "user", "content": "Summarize the plot of 'Emma'."}],
)
```

The prompt must also reach the model's minimum length to be cached.